**How Claude for Government decides which tenant a user reaches**

When someone signs in to Claude for Government, the part of their email address after the @ sign determines the tenant they are routed to. If the tenant has no verified domain, members are unable to sign in. The minimum requirement is one domain that has completed domain verification, which is handled by a tenant administrator under Identity and access.